**Some Claude API responses have thinking and others have none**

An application logs its Claude API traffic and notices that only part of the responses carry a thinking block. The first explanation to consider is that Claude didn't need to think about those requests and answered them directly. Where more reasoning was needed, a higher effort setting is the remedy, but code still has to cope with a missing block, because it can be absent at any effort level. On Claude models that use it, this behavior comes from adaptive thinking.